**What makes `auth.claude.com` answer `invalid_scope`?**

*My pushed authorization request for a Linked billing app gets refused with this error. How do I tell a configuration mistake from something temporary?*

Look at the app's **Permissions** tab in the Claude Console and at when you last changed it. For an OAuth app that uses Linked billing (beta), `auth.claude.com` refuses a pushed authorization request with `invalid_scope` when it asks for a scope that the app doesn't have. Asking for `offline_access` while **Offline access** is off is one example.

The temporary case comes in the few minutes after you change the app's scopes. A request sent before the change reaches `auth.claude.com` is refused too. If you edited the scopes moments ago, wait and send the request again.